**`include_archived` on List Vaults**

`include_archived` is an optional boolean query parameter of List Vaults (`GET /v1/vaults`), a beta endpoint of the Claude API. It decides whether archived vaults are part of the results. The default is `false`, so a request that omits the parameter returns no archived vaults. Setting it to `true` adds them to the list.

```bash
curl "https://api.anthropic.com/v1/vaults?include_archived=true" \
    -H 'anthropic-version: 2026-10-21' \
    -H 'anthropic-beta: managed-agents-2026-04-01' \
    -H "Authorization: Bearer $ANTHROPIC_API_KEY"
```